Eleven categories organize the tools that London Stock Exchange Group (LSEG) provides through the LFA MCP Server: Bond Pricing (`~~bond-pricing`), FX Pricing (`~~fx-pricing`), Interest Rate Curves (`~~ir-curves`), Credit Curves (`~~credit-curves`), FX Curves (`~~fx-curves`), Options (`~~options`), Swaps (`~~swaps`), Volatility Surfaces (`~~volatility`), Quantitative Analytics (`~~qa`), Time Series (`~~time-series`) and Fixed Income Analytics (`~~yieldbook`). The grouping exists for clarity. When a command points to a tool, it uses the exact name, such as `interest_rate_curve` or `bond_price`. This is the convention of the LSEG Financial Analytics Plugin.